A subtitle-generation service mixes several Claude models, some of them older, and now wants each film distributor's own Claude organization to pay for its usage. Does every model in the pipeline qualify?

The fitting feature is linked billing, in beta on the Claude API. Each model ID in the service's configuration should be compared with the supported set:

- **Fable:** `claude-fable-5-2`, `claude-fable-5-1`, `claude-fable-5`
- **Mythos:** `claude-mythos-5-2`, `claude-mythos-5-1`, `claude-mythos-5`, `claude-mythos-preview`
- **Opus:** `claude-opus-5-6`, `claude-opus-5-5`, `claude-opus-5`, `claude-opus-4-8`, `claude-opus-4-7`, `claude-opus-4-6`, `claude-opus-4-5-20251101`
- **Sonnet:** `claude-sonnet-5-6`, `claude-sonnet-5-5`, `claude-sonnet-5`, `claude-sonnet-4-6`
- **Haiku:** `claude-haiku-5-5`, `claude-haiku-4-5-20251001`

That makes 20 supported models. Two of the IDs end in a date, `claude-opus-4-5-20251101` and `claude-haiku-4-5-20251001`. A pipeline step on a model outside this list should move to a listed one before the service counts on linked billing for it.